The runbook skill in Anthropic's Operations plugin names four situations in its description where it should be used. The first is documenting a task that on-call or ops staff need to run repeatably. The second is turning tribal knowledge into exact step-by-step commands. The third is adding troubleshooting and rollback steps to an existing procedure. The fourth is writing escalation paths for when things go wrong.